Which tables in a PostgreSQL database are the biggest? The query below answers that by ranking them from largest to smallest.

```sql
SELECT relname, pg_size_pretty(pg_total_relation_size(relid))
FROM pg_catalog.pg_statio_user_tables
ORDER BY pg_total_relation_size(relid) DESC;
```

The `DESC` keyword on the size expression produces the ranking, and each row pairs `relname` with a size passed through `pg_size_pretty`. Anthropic's Data Analyst plugin carries this table sizes pattern in `/explore-data`, its skill for profiling a dataset, for cases where a data warehouse is connected.